Running Claude inference on Azure infrastructure through Microsoft Foundry requires a model with the Hosted on Azure option, and every such model can also be hosted on Anthropic. In the Haiku family these are Claude Haiku 5.5 (`claude-haiku-5-5`) and Haiku 4.5 (`claude-haiku-4-5`). The Sonnet choices are Claude Sonnet 5.6 (`claude-sonnet-5-6`), Sonnet 5.5 (`claude-sonnet-5-5`) and Sonnet 5 (`claude-sonnet-5`). For Opus, pick Claude Opus 5.5 (`claude-opus-5-5`), Opus 5 (`claude-opus-5`) or Opus 4.8 (`claude-opus-4-8`).